**How long can a Claude tool's identifier be, and which characters may it use?**

The ceiling is 128 characters and the floor is one. Only four kinds of character are allowed: unaccented letters in either case, digits, the underscore and the hyphen. So `get_stock_price` is acceptable, while `get stock price` is not, because of its spaces. In the Claude API, this rule governs the `name` field of a user-defined tool and is written as the regex `^[a-zA-Z0-9_-]{1,128}$`.